**Q: To save time, may my control run reuse the already-built output and only redo the grading? The Claude app's build step isn't deterministic.**

It may not. In eval hill-climbing on a Claude-powered app, the no-change control is a run without your candidate change, scored alongside the candidate so that you have a current reference. The "lever" is whatever you're changing, such as a prompt. When a stochastic build sits between that lever and the score, the control must re-run the build, not just the scorer. Repeated runs only re-sample the noise they actually repeat, so re-grading a once-built artifact leaves the build's variance unmeasured. Rebuild from the unchanged version, score that, and then compare the candidate with it.